**How much was removed when an agent proxy profile was deleted?**

To learn how many credentials, destinations and rules disappeared with a deleted Claude Code agent proxy profile (a reusable access-policy bundle), read the count and its flag together. The counts are best-effort, so zero is ambiguous on its own. If `deleted_rules_unknown` is true, `deleted_rule_count` could not be worked out. `deleted_destinations_unknown` qualifies `deleted_destination_count` in the same way, and `deleted_credentials_unknown` qualifies `deleted_credential_count`. These six fields appear on the `ccr_agent_proxy_profile_deleted` activity, which the Claude Compliance API returns from `GET /v1/compliance/activities`.